Readers of an intake summary from Anthropic's legal-clinic plugin are meant to learn when the questions were generic rather than tailored to the clinic. If no practice-area guide from the supervisor exists, Claude is instructed to use the generic intake and then, at the end of the summary, to say that the intake was generic and that the supervisor can adapt the questions to the clinic type by running `/legal-clinic:build-guide`. The instruction is part of the `/legal-clinic:client-intake` skill in the anthropics/claude-for-legal repository.